**Async is chosen per call, not in the tool definition**

Async tools in the Claude API have no marker in a tool's definition. On a model that supports them, your application decides for each custom tool call whether to answer with a running result, a `tool_result` with `"status": "running"` whose output follows later. One option is to answer every call of a slow tool that way. Another is to do so only if the tool hasn't finished after a few seconds. A third is to let Claude choose through a tool input that you define yourself, such as `run_in_background`.